# How to set a Claude Tag Bundle's Plugins with curl

These steps use Update Bundle Plugins, a beta Claude Tag method among the Claude API's organization endpoints, to choose the Plugins that a Bundle holds.

**1. Set your variables.** Put your key in `ANTHROPIC_API_KEY` and the Bundle's identifier in `BUNDLE_ID`. A Bundle identifier begins with `capp_`, so a value that begins with `plugin_` belongs in the request body and not in the path.

**2. Write out the complete list.** The call sets the full list, so include every Plugin the Bundle should end up with. An entry that the Bundle already holds can be sent back exactly as it is, and such a Plugin can always be kept.

**3. Send the request.**

```bash
curl https://api.anthropic.com/v1/organizations/claude_tag/bundles/$BUNDLE_ID/plugins \
    -H 'Content-Type: application/json' \
    -H 'anthropic-version: 2026-10-21' \
    -H 'anthropic-beta: experimental-claude-tag-2026-10-21' \
    -H "Authorization: Bearer $ANTHROPIC_API_KEY" \
    -d '{
          "plugin_ids": [
            "plugin_01JyHfbRkZvD1gW7oTqXc3Ne"
          ]
        }'
```

The `anthropic-version` header here is `2026-10-21`, and `anthropic-beta` carries `experimental-claude-tag-2026-10-21`. The API key travels as a Bearer token in the `Authorization` header.

**4. Read the reply.** A 200 response carries a `BetaClaudeTagBundlePlugins` object. For the request above it looks like this:

```json
{"bundle_id": "capp_011CZkZjLP1cWxj5EtMmdgbq", "plugin_ids": ["plugin_01JyHfbRkZvD1gW7oTqXc3Ne"], "type": "bundle_plugins"}
```

Compare the returned `plugin_ids` with the list you meant to set. After this call the Bundle holds only `plugin_01JyHfbRkZvD1gW7oTqXc3Ne`.